Policies in Vanta are the subject of the tools `createPolicies` and `checkRemainingPolicyDrafts`, controls have `createControls`, and `createPolicyControlMappings` names both. Tests have `assignTestOwnership`, while evidence requests and documents have `addDocumentsToEvidenceRequest` and `createCustomDocuments`. These seven names come from the tool list of the Vanta connector, a plugin in the Claude marketplace on claude.com. A user sees them subject to their own permissions and to the features enabled for the connected organization.